**Policy Redrafter**

Policy Redrafter is an agent in the `regulatory-legal` plugin of Anthropic's Claude for Legal repository. It produces a marked-up policy redraft that closes a gap. The redraft is a proposal for the policy owner's review, not a direct edit to source documents, so the agent does not change the policy files themselves. It is run with:

```
/regulatory-legal:policy-redraft
```